Designing storage for Claude Enterprise chat data starts with knowing what each object describes. In the Claude Compliance API's documented example, a message has `id`, `role`, `created_at` and `content`, an array of blocks with `type` and `text`. A tool-generated file looks like this:

```json
{
  "id": "claude_gen_file_01TbR8wAcCeFhJkLnPqStUvX",
  "filename": "requirements_summary.csv",
  "mime_type": "text/csv",
  "size_bytes": 2048,
  "md5": "89968669461d95416549937168269d6b"
}
```

The uploaded file under `files` adds `created_at` to those fields. An artifact is described by `id`, `version_id`, `title` and `artifact_type`. These shapes come from Get chat messages.